**The `using (source.StartActivity(...))` block and the spans inside it (Anthropic C# SDK)**

`using (source.StartActivity("summarize_issues")) { ... }` marks the stretch of C# code covered by an application's own OpenTelemetry span. An Anthropic C# SDK call placed between the braces yields three nested levels: the application's span holds the SDK span, and the SDK span holds the Claude API span. Here `source` is an `ActivitySource` named `"MyService"`, a name that the tracer provider must also list through `AddSource`.

```csharp
using var tracerProvider = Sdk.CreateTracerProviderBuilder()
    .AddSource("com.anthropic.sdk.csharp*")
    .AddSource("MyService")
    .AddConsoleExporter()
    .Build();

AnthropicClient client = new();
var source = new ActivitySource("MyService");

using (source.StartActivity("summarize_issues"))
{
    var message = await client.Messages.Create(parameters);
}
```